**Testing a plugin marketplace before it syncs into claude.ai**

An admin of a Claude Enterprise organization (without HIPAA readiness enabled) can find out whether a plugin marketplace would synchronize into claude.ai without connecting or saving it. The right Plugins API endpoint depends on where the content lives. A `.zip` of the marketplace directory goes to Validate Plugin Marketplace Archive. A marketplace in a public GitHub repository is checked with a `POST` to `/v1/organizations/plugin_marketplaces/validate_repository`, the endpoint named Validate Plugin Marketplace Repository.